You have no self-service way to transfer a linked cloud account between Anthropic organizations, which makes the choice of organization worth confirming at the start. To see which one the link will be made from, read the name shown at the bottom of the sidebar in the Verification Portal. If it's the wrong organization, click the name and pick another.